# Design note: where the sandbox network controls end

The `cma-sandboxes` Helm chart isolates Claude Managed Agents self-hosted sandboxes on Kubernetes with network policies. This note records four boundaries of that design and who handles each.

**Traffic to nodes belongs to the operator.** Kubernetes always allows traffic between a pod and the node hosting it, and most policy engines skip cluster nodes when they apply address-range rules. The chart's policies therefore do not govern what a sandbox sends to the cluster's own nodes. Any port a node listens on has to be closed on the node itself.

**The start-up check is narrow.** When the worker container in a sandbox starts, it confirms that it cannot connect to two addresses, the cloud metadata address and the cluster's API Service address, and it will not run if either is reachable. A running worker proves nothing about the control plane's own endpoint or about other ranges the operator owns.

**IPv6 is shut rather than filtered.** The default IPv4 policy works by listing excluded ranges. A cluster's IPv6 ranges are usually global addresses, which no fixed except list can name, so the chart blocks all IPv6 egress and has no setting to enable it.

**Hostname filtering leaves DNS open.** `egress.mode: fqdnGke`, available on GKE with Dataplane V2, limits where a sandbox connects. It does not inspect what is sent, and it does not restrict which names the cluster's DNS will resolve, so code in the sandbox can embed data in lookups that reach the name server of a domain it picks. The mode carries no list of excluded internal ranges and relies on each listed name's DNS for the host's location, so only hosts with trusted DNS belong on the list. Connections to an IP the sandbox never resolved, or to an address that a permitted name resolved to earlier, are not matched.